**`auto_stop=False` on the Python work poller**

`auto_stop` is an argument to `client.beta.environments.work.poller()`, the Python SDK method that claims sessions for self-hosted Claude Managed Agents (beta). Set it to `False` when your code uses the poller to launch one sandbox per session, because the launched sandbox owns the stop call. In this fragment, `client` is an `AsyncAnthropic` and `launch_container` is your own function:

```python
async for work in client.beta.environments.work.poller(
    environment_id=environment_id,
    environment_key=environment_key,
    auto_stop=False,  # the launched sandbox owns the stop call
):
    await launch_container(work)
```